`sdk_host.url` and `sdk_host.url_scheme` are added to Claude Code's `claude_code.host.mobile_simulator.action` OpenTelemetry event (v2.1.213 or later) on `open_url` calls to Claude Desktop's iOS Simulator tools. Before sending the URL, Claude Desktop strips any user name and password and substitutes `redacted` for query values and for the fragment. The host and path stay, and query parameter names can stay too. A `file:` URL, or one without a host, is reported by its scheme only.